**Why tabs return, or don't, in a Code session**

Reopening a Code session's **Browser** pane within 7 days restores its tabs in Claude Desktop on third-party (3P), starting with version 20.3155.0. The tab data is stored encrypted on the device. Tabs aren't saved for HIPAA-ready organizations on the Enterprise Admin Console. Elsewhere, the outcome depends on one setting in the built-in browser's menu: tabs are saved while it remains at its default and are no longer saved once the user chooses **Until quit**. That setting is **Keep cookies**.